**Shared access permissions in Zoom apps**

Shared access permissions are an authorization that comes into play when a Zoom app reaches beyond the person who installed it. Zoom users who hold Schedule Privilege or role-based access can act on behalf of other users. According to the partner-built Zoom plugin's API Architecture guide, if an app accesses resources of a user other than the one who installed the app, that user must have authorized shared access permissions.